**Fixing text that is too small on a Claude-made widget**

Hard-to-read text on a home screen widget built by Claude has two remedies: request larger text from Claude, or give the widget a larger size. Size is changed with a touch and hold followed by dragging the edges. The text also follows the Android font size, but only where the widget has space for it. This is how custom widgets behave in Claude for Android, a beta feature of the Pro, Max, and Ultra plans.